An HVAC contractor's nephew helps with marketing and keeps making new designs for posts that only needed a crop, and once for an email that needed no image at all.

The content calendar in the social-content-engine skill, part of Anthropic's Small Business plugin, guards against both. It has one row per post, and the `Path` column decides whether a row ever touches Canva:

```
| Date | Channel | Path | Theme | Asset type | Angle | Status |
| Jul 8 | Instagram feed | Canva (social) | Summer tune-ups | Square post | "before the first 95-degree day" | draft |
| Jul 11 | Email | Text-only | Service plan renewal | Email body | "your plan renews Aug 1" | draft |
```

The skill has Claude tag every email row `Text-only` before presenting. Repurposed rows are tagged against the asset they come from, as in `Repurpose of Jul 8 IG`, so nobody regenerates a design that already exists.